# Stocking a worker host: a preparation checklist for Claude Managed Agents

Use this list before pointing a Claude Managed Agents session (beta, header `managed-agents-2026-04-01`) at a self-hosted sandbox. A sandbox is the isolated workspace where the agent runs commands and edits files. In the self-hosted option it sits on your infrastructure, and a program you run, the worker, executes the agent's bash and file tool calls.

**1. Install every tool the agent calls.** A cloud sandbox, which Anthropic runs, comes with runtimes and packages preinstalled. None of that is supplied to a self-hosted sandbox. List the languages and utilities that the agent's tasks need, and make sure the worker provides each one, because the agent has nothing beyond that.

**2. Put the input files in place.** The `file` session resource belongs to cloud environments. When you self-host, staging the documents or datasets that the agent will read is your step.

**3. Mount the repository.** The `github_repository` session resource is also unavailable, so getting a GitHub repository into the sandbox is up to you. Mounting it yourself does not bring back repository skill discovery, which is another feature you give up by self-hosting.

**4. Harden the image.** You operate the worker hosts, which makes hardening the sandbox image your task.

**5. Decide what can leave the host.** Network egress is under your control and follows your own network policy. In a cloud environment you would instead set network rules on the environment.

**6. Separate the sessions.** A cloud environment gives each session its own fresh Linux container. On your own hosts, keeping one session isolated from another is work that you do.

Items 1 to 3 replace conveniences that a cloud environment provided. Items 4 to 6 are security duties that come with being the operator.